**Async tools: five further kinds of call that don't qualify**

Async tools in the Claude API let a call stay open after a `status: "running"` result. Calls to Anthropic-schema client tools, such as bash, and calls whose tool the request no longer defines are excluded. Five more kinds can't be async either:

- a server tool call
- a call to a tool of the MCP connector
- a call to the wait tool, which Claude uses to wait for a result
- a call made by Claude's code, known as programmatic tool calling
- a call whose result has `tool_reference` blocks